Tracing one family line back six generations is painfully slow in a genealogy assistant built on the Claude API. Each record lookup reveals a parent's ID, which leads to another lookup, and token usage climbs with every step.

Standard tool use explains the symptom. Every tool call is a round trip: Claude calls the tool, the result enters Claude's context, Claude reasons, and only then makes the next call. Chained calls accumulate latency and tokens, and most of the intermediate data, such as the full record of each ancestor along the way, is never needed again.

Programmatic tool calling addresses this by letting Claude compose those calls into one script. The script runs in the code execution container, follows parent IDs with normal control flow, and receives each tool result itself. Only the final output, here the finished lineage, returns to Claude.